**Confirm access, then edit the model ID**

Order matters when a verified organization upgrades its Claude Mythos model. The access check comes ahead of this Python edit:

```python
model = "claude-mythos-5-1"  # Before
model = "claude-mythos-5-2"  # After
```

The newer ID refers to Claude Fable 5.2's counterpart for organizations that Anthropic has verified through programs such as the Cyber Verification Program. That model is Claude Mythos 5.2, and your organization's access to it is what needs confirming.